**What can be known about Claude API latency without an eval**

An eval is a project's repeatable test of answer quality. Many applications that call the Claude API have none, and their developers still want shorter waits. Part of the work can proceed anyway, and part of it cannot.

The investigative work needs no eval. It begins with a profile, which comes from reading the code that calls the API together with any timing logs, and it establishes what people wait for and where the time goes. From the profile follow a list of options and proposed diffs. With no eval available, the options least likely to change answers go first, and those most in need of a quality check are marked.

The verdict does need an eval. A latency change is a win only when a measurement shows that the wait fell and the eval shows that quality held on this workload. No change is exempt, including caching, streaming and limits, because none is safe for quality until checked. Timings collected without an eval therefore indicate directions. They carry the label "quality not checked", and the label follows the change onto the diff, the report and any commit message.

Two routes lead forward from that position. The thorough route is `/claude-api build-eval`, the subcommand that constructs an eval for a project lacking one, which makes it possible to show that answers survived a change. The inexpensive route is to take a sample of real inputs, produce outputs with the old and new setups, and read them side by side. The comparison is a cheap quality check, but it is no substitute for an eval, and results backed only by it keep the label. Whether to ship such a change is the project owner's decision.